**Q: Claude Code shows `Press ← again to open agents`, so I keep tapping the left arrow and nothing happens. My coworker says I have to stop pressing for a full second. Is that right?**

Your coworker is describing behavior before v2.1.268. Back then, each ignored press restarted the wait, so steady tapping didn't switch until you paused for over a second.

Claude Code v2.1.268 changed the timing. After the first `←` showed that prompt, the first press arriving at least a second later switched to agent view, the research-preview screen for background sessions, even when quicker presses in between were ignored. The same rule covered `Press ← again to go back to agents` in an attached session. If steady tapping never switches for you, you are probably on a version older than v2.1.268.